A developer tuning a Claude-powered support bot has run five rounds of prompt edits and keeps scrolling through logs to recall which edit helped. In Claude Platform's eval workflow, this loop of proposing a change and rescoring is called a hillclimb, and each version tried is a variant. A custom results page, meaning a page built in addition to the standard `report.html`, answers the developer's question through its ordering: variants come first, and individual cases follow.

Each variant gets one row. The row holds a one-line description of the change, the held-out score with its interval, the train score, and the guardrail and cost columns from the hillclimb status table. The best variant is marked. The support bot's developer can read down those rows to compare the edits on quality and cost before opening any single conversation.